Before catching a train, Dani wants Claude Code to spend about four hours migrating test files on a cloud VM. Her habit is to type the instruction, press Enter and shut the laptop at once.

Dani works in a Claude Desktop SSH session, which runs Claude Code on the VM while she directs it from Desktop. With her Claude account, Desktop handles the sign-in on the VM, and the task waits or stops when that sign-in expires. For a task that needs six hours or less, the routine is short:

1. Send the last message.
2. Watch for Claude to start responding.
3. Wait two minutes from that point, so that Desktop can renew the sign-in.
4. Close the laptop or quit Desktop.

This routine covers only tasks of up to six hours. A longer one needs Desktop to stay running and connected.